**How do I know whether our tunnel is a research preview one?**

*I inherited an MCP tunnel in our Claude Enterprise org and don't know its history. Before I follow troubleshooting steps, how can I tell what it is?*

Have an Owner or Primary Owner open the tunnel's page from **Organization settings > Tunnels** in claude.ai. Any one of three signs marks a research preview tunnel: a **Beta** badge, a **Beta token**, or the absence of a **Connect tokens** section.

If you see one, find out which release you run. The Claude Enterprise troubleshooting steps apply to a research preview tunnel only on release 3.0.0 or later. On anything earlier, follow the procedure for upgrading from research preview, or contact your Anthropic account team.